Co-host status in a Zoom Video SDK session has no number of its own among the two role values that the Zoom plugin for Claude documents. It goes to users who arrive later carrying the same value as the host, who is the first joiner with that value. In the JSON Web Token this is `role_type` set to 1. Setting `role_type` to 0 produces a participant, even for someone who is first to join.